**We turned on GitHub auto-merge. Could a pull request land with nobody looking at it, even with Claude Approvals installed?**

Yes. When the Claude Approvals policy, the file in your repository that says who has to approve, doesn't require a person's approval, auto-merge or a merge queue can merge a change with no one acting. To close that gap, add this rule to a root policy file that you enforce, and make the **Claude Approvals** check required in GitHub:

```yaml
# .claude/approvals.yml
version: 1
rules:
  - purpose: "A change takes one person who isn't an author."
    paths: ["**"]
    nested: inherit
    verdict:
      claude: comments
      seats: [{ count: 1, from: [humans, "!pr/authors"] }]
    advisory: [claude/code_review]
```

A machine user (an account a script or agent drives) can fill that seat unless you exclude its login. A repository rule can also replace an organization policy's rules, so set `nested: inherit` on an organization rule first to keep it.